Holdings and performance figures at the level of the individual tax lot are among the data an advisor can pull through Claude, along with client and account lookups, private fund activity, and a review of fees and transactions. The Claude marketplace attributes these capabilities to the Black Diamond plugin, whose listing describes it as connecting Claude to a user's Black Diamond data.